Some individual Claude users on Pro, Max, and Ultra plans began getting a way to request changes to an artifact while staying inside it. Anthropic described this rollout in a Claude changelog entry dated November 30, 2026, which labeled the capability a beta and said it was reaching only some accounts on those three plans. The capability belongs to Claude's Artifacts feature, and the entry's headline names it: "Ask Claude from inside an artifact, now in beta."